**What kind of CA replaces the signer of a supplied MCP tunnel certificate?**

A self-signed root, used only for the tunnel, is what takes over when you change the certificate authority (CA) behind a server certificate you supplied to a Claude Enterprise MCP tunnel. It comes from your certificate system and has to satisfy every one of the CA certificate requirements for tunnels. Make a new directory for its certificate and name the file `ca.crt`. In the procedure "Replace the CA of your server certificate", this work is the step titled "Create the new CA".